**What happens when `anthropic.claude-opus-5` is sent alone**

`anthropic.claude-opus-5` is the base Bedrock model ID for Claude Opus 5. Passed to Amazon Bedrock with no prefix, it fails in most AWS regions with HTTP 400 and a message like this:

```text
Invocation of model ID anthropic.claude-opus-5 with on-demand throughput isn’t supported. Retry your request with the ID or ARN of an inference profile that contains this model.
```

The same applies to other Claude base IDs. Exceptions exist: AWS's card for a model can show regions where the bare base ID works.